**Q: A colleague told me a plugin's `source` path in the claude-for-legal marketplace can't climb up a directory with `..`. Is that so?**

Your colleague is right. Invariant I9, one of the `claude-plugins-official` marketplace rules that also apply to anthropics/claude-for-legal, says `source` paths and URLs must contain no `..` and no shell metacharacters. A second invariant, I8, governs the same field: every vendored `source`, written in the form `"./<dir>"`, must point at a directory that has a `.claude-plugin/plugin.json` file, the plugin's manifest. The repository's CLAUDE.md lists both among the invariants most likely to trip a contributor.